Lena, a bookkeeper, paid for Claude Max on the web two weeks ago, and today her firm added her to its Claude Team plan. She has put a note on her calendar to cancel the old plan by hand, and she assumes the rest of the period is lost money.

The note isn't needed. When a personal Claude account is migrated to a Team or Enterprise organization, a Pro, Max, or Ultra subscription bought directly from Anthropic, meaning not through a mobile app, is canceled automatically as part of the move. Lena also receives a prorated refund for the unused time. Anthropic issues it about 24 hours after the plan is canceled. Depending on her bank, several more business days can pass before it shows on her statement. Subscriptions bought through Google Play or the Apple App Store follow different rules.